**`{"type": "auto"}` on a custom tool**

`{"type": "auto"}` is the `permission_policy` value that makes the server check each call to a custom tool in Claude Managed Agents (beta). The field is `permissionPolicy` in Java and PHP and `PermissionPolicy` in C# and Go. Because your code is what runs a custom tool, it should run only the calls that are allowed.

```json
{
  "type": "custom",
  "name": "get_weather",
  "description": "Get current weather for a location",
  "input_schema": {
    "type": "object",
    "properties": {
      "location": { "type": "string", "description": "City name" }
    },
    "required": ["location"]
  },
  "permission_policy": { "type": "auto" }
}
```